**Q: My helper for the Anthropic Python SDK only works async. Where does it go, and which async library should it use?**

Put it on the `Async*` resource only, as `AsyncWork.worker` does. The CLAUDE.md in the anthropic-sdk-python repository says not to add a sync method that casts the client.

For the library, use `anyio`. Async helpers in this SDK rely on it, including `anyio.Path` and `anyio.to_thread.run_sync`, so that they work under any event loop the client supports. CLAUDE.md names two things to avoid: calling `asyncio` directly, and blocking on `pathlib` I/O.